**Q: How many clients should I expect my MCP server to serve, one or lots?**

It typically depends on the transport, the mechanism that carries messages between client and server in the Model Context Protocol (MCP).

- A local MCP server that uses the STDIO transport typically serves a single MCP client. STDIO uses standard input/output streams between processes on the same machine.
- A remote MCP server that uses the Streamable HTTP transport typically serves many MCP clients.

These are typical patterns rather than stated requirements. The filesystem server launched by Claude Desktop is an example of the local STDIO kind, and the official Sentry MCP server is an example of the remote Streamable HTTP kind.